**The outage that began before any pod was replaced**

A moving company's developer mistypes an outbound network rule for the Kubernetes pods that run its Claude Enterprise MCP tunnel. Seconds after deploying, crew schedulers report that Claude can't reach the booking tools, although the original pods are all still running.

The developer had expected a bad edit to stall on the new pods and leave the old ones alone. Network policy edits behave differently. On Kubernetes, a change to the tunnel's egress policy (its outbound rules), or to any other `networkPolicy` value, applies immediately to the pods that are already running. A wrong egress rule cuts their connections before `kubectl -n mcp-tunnel rollout status deployment/mcp-tunnel` or any other rollout check can catch it.

Because no later check comes in time, examine an egress or `networkPolicy` edit carefully before you deploy it.